Receiving live media from Zoom meetings or webinars through Realtime Media Streams (RTMS) begins with an app built at marketplace.zoom.us. Searching for "rtms" finds what the app needs in two places: once when adding events and once when adding scopes. Before the events are added, Enable Event Subscription is turned on under Features -> Access. The app itself is created from Develop -> Build App, and the type that the Zoom plugin's `zoom-rtms` skill (anthropics/knowledge-work-plugins) specifies for this case is General App, User-Managed.